**Q: Our product ships to customers on Google Cloud and on Microsoft Foundry, and we can't predict which offering each one has. Is there a Claude model whose on-demand compaction support holds across all of them?**

Seven models qualify: Claude Opus 5.5, Claude Opus 5, Claude Opus 4.8, Claude Sonnet 5.6, Claude Sonnet 5.5, Claude Sonnet 5 and Claude Haiku 5.5. Each is listed for on-demand compaction on Claude Models on Google Cloud (Anthropic managed), Claude Models on Google Cloud (Google managed), Microsoft Foundry (hosted on Anthropic) and Microsoft Foundry (hosted on Azure).

The Azure-hosted offering sets the limit, as the other three list 17 models. On all four, on-demand compaction (a summary your application requests with the `compaction` parameter) is a Messages API beta that requires the `compact-2026-09-04` header.